**Nobody edited the history, yet dozens of blocks differ**

An app can change its Claude API history unintentionally. A `.strip()` on content trims text, a `from_dict`/`to_dict` pair coerces keys, and JSON re-encoding reformats numbers or interior whitespace. The diff of two requests then fills with small `changed at char N` entries over several block types. Preserved thinking, which needs the conversation before a replayed `thinking` block unchanged, labels this `reserialized`, kind `blocks_modified`. Store the wire JSON and resend it, never messages rebuilt from domain objects.